A continuous improvement engineer hands over two exports and expects a list of bad part numbers and missing work orders to chase. One file turns out to cover a period the other barely touches.

The data-consolidate skill in Claude for Manufacturing tells Claude to check for a date-window mismatch (Class 7, sources covering different date ranges) first, before any other mismatch class is reported. A window gap creates apparent mismatches across every key at once and explains most large mismatch counts. Reporting other classes on top of an unnoticed gap would send the engineer after problems that do not exist.

There is also a hard stop. Following the plugin's shared rule in `absent-is-not-zero.md`, sources whose coverage windows do not overlap meaningfully are not joined at all.